`traces` is an optional argument of the `anthropic_telemetry_destination` resource in the Anthropic Terraform provider. It holds the settings for the traces that an OpenTelemetry destination receives. When it is left out, every setting takes its default, as in this configuration with a placeholder URL:

```terraform
resource "anthropic_telemetry_destination" "example_telemetry_destination" {
  endpoint_url = "https://gateway.example.com"
  workspaces   = { all = {} }
}
```